The monthly bill for a transit-advocacy site has jumped. Its pipeline extracts ridership figures from crowded agency charts, and the developer had pushed Claude Sonnet 5.5 to `max` effort, hoping that more thinking would cut the misread values. The requests include no tools.

For charts, the better lever is tooling. Letting Claude Sonnet 5.5 crop, zoom, or run code on the image improves chart reading more than raising effort does. Testing compared the two setups directly: the model with tools at `high` effort read charts more accurately than it did without tools at `max`, and the `high` setup cost a fraction as much.

The fix is to declare an image tool, such as the one in the crop tool recipe (https://platform.claude.com/cookbook/multimodal-crop-tool), and lower effort to `high`, the Claude API default for this model. That comparison was measured on charts; technical drawings still gain most at `xhigh` and `max`.